### Policy-loading errors from `claude --cloud <session-id>`

`Couldn't verify your organization's policy for cloud sessions. Check your network connection and try again.` is what Claude Code shows when `claude --cloud <session-id>` runs before your organization's policy has finished loading. Claude Code declines the send instead of assuming cloud sessions are permitted; check your network connection and retry. A related message, `Cloud sessions aren't available:` with a cause after it, means loading the policy actually failed. The remainder of that message explains how, and that cause is what to act on.